**If I wait until after we've accepted the EFS terms to link a second organization to our Verification Portal profile, does it avoid the Compliance API?**

Don't count on it. An organization that gets linked to your Verification Portal profile after you accept the Enterprise Frontier Safeguards (EFS) terms can get the Compliance API too. In a Claude Console organization that has EFS, you also can't turn the Compliance API off yourself.

A parent relationship behaves differently from a portal link. When a Claude Console organization has a parent organization, the Compliance API doesn't spread up to the parent, and it doesn't spread across to the parent's other organizations. This applies when you get access to EFS, which is in beta, on Claude Platform on AWS.